Why would an admin script ignore a freshly exported token? A developer of a pet-adoption matching service asks this after signing in to her Claude Console organization with the `ant` CLI. Her shell startup file sets `ANTHROPIC_API_KEY` for everyday calls to Claude, and she had forgotten about it.

That variable wins. As long as `ANTHROPIC_API_KEY` is set, the SDK and the `ant` CLI use the key and not the token with the `org:admin` scope, the one that manages the organization. She removes it in the shell that she keeps for administration:

```bash
unset ANTHROPIC_API_KEY
export ANTHROPIC_AUTH_TOKEN=$(ant auth print-credentials \
  --profile admin --access-token)
```

From then on, the SDK and the CLI in this shell send the exported token on every call. The active profile makes no difference there, so activating another profile does not stop this shell from sending the admin token.